**I thought /weekly-crm-summary in Windsor.ai for CRM just totals up this week's numbers with nothing to compare them to. Is that all it does?**

No, the command is built around a comparison. In the Windsor.ai for CRM plugin for Claude, /weekly-crm-summary sets the last 7 days in the CRM against the 7 days before. Five measures are covered: new contacts, new deals, won deals, won revenue and open pipeline. Reading the two periods side by side shows whether each figure rose or fell from one 7-day window to the next.